**Dropping reasoning from the middle breaks what follows**

Imagine thinking blocks A, B, C and D in a Claude API conversation on a model with preserved thinking, for example Claude Sonnet 5.6. Sending C and D works, as does A and B, or no thinking whatsoever. Sending A, C and D does not: with B missing, C and D become invalid, and the request fails the prefix check and can get a 400 error. The cause is that every block stores which block preceded it when it was produced. Whichever valid option you pick, the omitted reasoning is lost to Claude.